**Comparison study: two teams, one commerce blueprint**

Two teams at a sporting goods retailer each set out to build a merchant agent with Claude. Both used the open-source blueprint from Anthropic's commerce agent guide, and they chose different build paths. That was possible because the blueprint is not bound to one path: it runs on the Messages API, on the Claude Agent SDK and on Claude Managed Agents.

**The first team chose the Messages API.** Its engineers wanted as much control as Claude's build paths allow, and the Messages API offers more than the other two. They accepted the responsibilities that this path assigns to the developer, which are the agent loop (the cycle that moves the agent through its work), the running of their own tools and the running of their own infrastructure.

**The second team chose the Claude Agent SDK.** Its engineers preferred not to own the loop or tool execution, and the SDK provides both. One duty did not go away, because the SDK works inside a process that the developer operates.

| Responsibility | Messages API team | Claude Agent SDK team |
|---|---|---|
| Agent loop | Written by the developer | Provided by the SDK |
| Tools | Run by the developer | Execution provided by the SDK |
| Environment | Developer's own infrastructure | Process the developer operates |

A third team that wanted to operate no runtime at all could have run the same blueprint on Claude Managed Agents, where Anthropic hosts the runtime together with the agent loop and tool execution.